Two companies merged, and their recipe-development teams now share one self-hosted Claude Managed Agents server while keeping separate login systems. The developer wiring both in wants to tell, from the logs and from each resource, which side a person came from.

Each login system becomes an entry in `auth.issuers`, the list of OpenID Connect issuers that the server accepts tokens from. An entry requires three fields: `name`, `issuer_url` and `audiences`. The `name` answers the developer's need. It labels the issuer in log lines, and the server also records it as part of the creator of each resource.

```yaml
auth:
  issuers:
    - name: bakery
      issuer_url: https://login.bakery.example.com
      audiences: [recipe-agents]
      roles:
        - group: test-kitchen
          role: user
    - name: dairy
      issuer_url: https://login.dairy.example.com
      audiences: [recipe-agents]
      roles:
        - group: product-lab
          role: user
```

Besides the three required fields, every entry sets `roles`, `default_role`, or both. The list lives only in the YAML settings file.